Lunch service on a food truck starts at 11:30, so the script that waits for an agent's prep list may spend 90 seconds in total and then must fall back to yesterday's list. It repeatedly fetches the session's events.

Python offers two ways to put a wall-clock cap on polling Anthropic's Managed Agents events. The first tracks `time.monotonic()` at the loop level and exits explicitly. `finished` below is the developer's own check.

```python
import time

deadline = time.monotonic() + 90
while True:
    if time.monotonic() > deadline:
        break
    events = client.beta.sessions.events.list(session_id=session.id)
    if finished(events.data):
        break
    time.sleep(2)
```

The second wraps the work in `asyncio.wait_for()`. HTTP read timeouts are no substitute: `timeout=(5, 60)` in `requests` and `httpx.Timeout(120)` apply per chunk and reset on every byte, so they do not limit total duration.